An inventory of team environments that Kamal Forde keeps needs two columns: when each one was set up, and whether it has been retired. His current trick is to stamp each row with his laptop's clock, which only records when he ran the script. The `BetaWorkspace` object returned by the Claude API's beta Create Workspace endpoint (`POST /v1/organizations/workspaces`) supplies both values directly. `created_at` is an RFC 3339 datetime string giving the moment the Workspace was created. `archived_at` uses the same RFC 3339 format for the moment it was archived, but it can also be `null`, which means the Workspace has not been archived. Kamal's parser must therefore accept `null` in `archived_at` and treat it as "not archived" instead of trying to parse it as a date.